`GoogleCloudBackend.fromEnv()` belongs to the Java SDK's support for Claude Models on Google Cloud (Anthropic managed). Use it to read Application Default Credentials, Google's mechanism from which the client gets an access token, along with the environment variables for the client's settings:

* Project ID: `ANTHROPIC_GOOGLE_CLOUD_PROJECT`, then `GOOGLE_CLOUD_PROJECT`
* Workspace ID: `ANTHROPIC_GOOGLE_CLOUD_WORKSPACE_ID`
* Location: `ANTHROPIC_GOOGLE_CLOUD_LOCATION`
* Base URL: `ANTHROPIC_GOOGLE_CLOUD_BASE_URL`